**Q: Obscure case, and Claude barely knows it. What does the law-student cold-call-prep skill say to do?**

Say so. The cold-call-prep skill, part of the Law Student plugin in Anthropic's anthropics/claude-for-legal repository, instructs Claude to admit it when it doesn't know a case well. The wording the skill supplies is:

> "I don't have a reliable read on this case — paste the text or casebook treatment and I can work from that. Otherwise my questions are educated guesses."

That response tells the student Claude has no reliable read, asks for the case text or the casebook's treatment, and warns that without it the predicted cold-call questions are only educated guesses.